# A Conversation About Who Reads the Result

Two engineers were looking at a session log from Claude Managed Agents (beta). The agent had started a workflow run, the background execution of a program that coordinates many agents.

**Ines:** The run ended, and the agent never said anything. I expected a summary.

**Tomas:** Usually you get one. `workflow_run.status_ended` is the last `workflow_run.*` event of any run, it includes `result`, and the agent then gets a turn to read how the run ended. Did you interrupt the session?

**Ines:** Yes, shortly before.

**Tomas:** After an interrupt, that turn might not come. Send a `user.message`, or read `result` yourself.

**Ines:** Are there other cases?

**Tomas:** Two delay it: the session is at its budget, or the primary thread is waiting on our client. With async tools, the agent can read the outcome even while a call waits on us. After an archive or a termination, the turn doesn't come at all.

**Ines:** The result here is `{"type": "stopped"}`. So the agent stopped it?

**Tomas:** Possibly. You also get `stopped` when the session was archived, and the event doesn't distinguish them. Our code shouldn't assume those are the only causes, so label it "stopped" and nothing more.

**Ines:** I think the run was paused at that point. Can a paused run end?

**Tomas:** It can. An idle run ends, for instance, when the agent stops it or the session gets archived. A running one ends in those two ways too, and also when its workflow completes, when it fails, or when its lifetime passes.